Priya, an automation engineer at a publishing house, is writing a script that turns down staff requests for certain connectors in the company's Claude Enterprise organization. Before she starts, she has to tell the administrator what kind of key to give her.

She should ask for an Admin API key with the `write:connector_requests` scope. That is the credential accepted by the Deny Connector Request endpoint, `POST /v1/organizations/connector_requests/{directory_connector_id}/deny`, which denies all members waiting on one directory connector. The key goes in the `Authorization` header, next to the required beta header:

```bash
-H 'anthropic-beta: ce-connectors-2026-09-16' \
-H "Authorization: Bearer $ANTHROPIC_API_KEY"
```

The endpoint is part of the Connectors API, which is in beta. It is available to Claude Enterprise organizations only; Claude Platform (Claude Console) organizations and organizations with HIPAA readiness enabled cannot use it.